The new Beautiful.ai plugin in the Claude marketplace, which builds and edits presentations in the chat, comes with a setup warning for anyone who used the earlier integration. Its listing on claude.com says: "Disconnect the old Beautiful.ai connector to avoid duplicate tools." The instruction concerns users who still have that older connector connected.